Keeping Claude's Slack channel and workspace settings in Terraform files is an option only for Claude Enterprise organizations. The limit comes from the Claude Tag API, a beta that no other type of organization can use. If your organization qualifies, the tool is the `anthropics/anthropic` provider, and the Terraform Registry lists the arguments and attributes of each of its Claude Tag resources.